Where will the visitor's saved likes and dislikes appear on disk? A developer building a museum audio guide asks this while drafting a startup script that copies files into place and tells the agent where to look.

With Claude Managed Agents (beta) in a self-hosted sandbox, neither step is needed. When the worker claims a work item whose session has memory stores attached, it downloads each store to its `mount_path` (`mountPath` in Java and PHP, `MountPath` in C# and Go). Cloud sessions use that same directory under `/mnt/memory/`, and the session's system prompt already describes it to the agent. A store called "User Preferences" ends up at `/mnt/memory/user-preferences/`.

The worker must be `ant` CLI 1.33.0 or later, or `EnvironmentWorker` from the Python, TypeScript, or Go SDK. The script must not create the store's directory: anything already at that path fails the work item.